An Enterprise admin may find that a member whose custom role is set to "All generally available" still cannot use Anthropic's vulnerability scanning feature. That setting leaves the feature out for as long as it is in beta. To fix this, the admin makes sure the custom role has two capabilities: **Claude Code** and **Claude Security**. A member on a custom role needs that pair to work with Claude Security.